**Q: I write .NET services and we want to call Claude through Vertex AI. Is there anything official for C#?**

Yes. The Anthropic C# SDK includes a dedicated package for this, called Anthropic.Vertex, which lets C# code use Claude through Vertex AI. Its client class is `AnthropicVertexClient`.

The Vertex provider first appeared in version 0.0.1 of the package, released on 2026-02-12. Later releases extended it: for example, 0.2.0 (2026-04-03) added the US multi-region endpoint, 0.6.0 (2026-10-14) added OpenTelemetry tracing, and 1.1.0 (2026-12-18) added token counting on the Vertex AI client. When you pick a version of Anthropic.Vertex, check which release introduced the feature that you need.